Claude 3.5 Sonnet, acting as judge in the recorded run of the Claude Cookbook's "Retrieval augmented generation" guide (July 2, 2024), graded answers on substance rather than wording. It compared each Generated Answer from the RAG pipeline with a reference Correct Answer and marked it correct when the same key information was present. Different phrasing did not count against an answer, and neither did extra detail, provided that the detail did not contradict the reference.